**Don't overlook subagents from older agent versions**

A subagent that only an earlier version of your agent lists still counts when cutting off a protected MCP server. Go through every version, collect the subagents, and strip that server's entries and toolsets from them and from the agent itself. Fresh MCP calls made under the grant then stop working, though one in progress may complete. In self-hosted Claude Managed Agents, this edit opens the procedure for stopping access given by workload authorization grants (beta).